**Replacing a fixed grid of tiles**

Ravi's homemade fix for tiny text in equipment diagrams is to slice every image into nine tiles and send them all to Claude, whatever the question is.

The zoom-tool pattern in the Claude Cookbook leaves the choice of when and where to look closer to Claude. It works because Claude sees the full image first, identifies the regions that need closer inspection, and re-reads them magnified.

Ravi sends the whole diagram with his question and makes a `zoom` function available that crops a pixel region from the full-resolution original and enlarges it. The Python SDK's beta `client.beta.messages.tool_runner` calls the function whenever the model asks, feeds the crop back, and stops at an answer or after `max_iterations`. The recipe's prompt includes this instruction:

```text
Use the zoom tool to examine any detail that is too small to read confidently.
```